To switch the new version of projects on or off in a Claude Enterprise organization, or to pick the roles allowed to use it, a member on a custom role needs more than the ability to manage members. Custom roles with that ability can only read the settings, and the same is true of the built-in Admin role. Editing requires Owner access (Manage), a beta permission for custom roles, and the controls are on the Projects page of Organization settings.